`injection failed` (HTTP 502) on an authorization server connection in Claude Tag's federated agent access most often means your server answered Claude's grant with an error. The reason Claude reports doesn't explain the refusal. Check your server's log for the `POST` to the token endpoint, allowing for log delivery delay, and fix the configuration that the refusal names.